In Claude Code, the `←` shortcut sends the session to the background and opens agent view. Anyone who prefers to be without that shortcut can switch it off with `leftArrowOpensAgents`. The file matters here: Claude Code holds this key in the global config, `~/.claude.json`, rather than in a user, project, or local settings.json file.